**Starting an isolated Claude Code session**

To give a Claude Code session a git worktree of its own, Desktop app users go to the Code tab and tick the worktree checkbox. From the command line, the same isolation comes from a flag, optionally followed by a worktree name such as `my_worktree`. A second flag, `--tmux`, puts the result in a dedicated Tmux session. The flag that creates the isolation is `--worktree`:

```
claude --worktree my_worktree --tmux
```